# How to reconnect a lab server or cluster to Claude Science in Claude

Remote compute connections from the standalone Claude Science app don't carry over to Claude, so each machine needs to be connected again.

**1. Check your plan.** Claude Science requires Pro, Max, Ultra, Team, or Enterprise. It is in beta, and some Team and Enterprise organizations don't have it yet. Visit claude.ai/science to see whether it's available to you. The Free plan doesn't include it, although a Free user who used the app with the same account may be able to add some app projects at claude.ai/move-claude-science.

**2. Check the machine.** It must run Linux, which includes Windows Subsystem for Linux (WSL), or be an Apple silicon Mac.

**3. Pick a connection method.**

- *Remote control* is the recommended method. You set it up by running one command on the machine. Code runs in a sandbox by default, which limits the files and sites the code can reach and so helps keep the machine and its data safe.
- *SSH* remains an option if you used it before. Connect from the Claude desktop app with your existing SSH key. Shell commands run without a sandbox, just as they did in the standalone app.

**4. On Team or Enterprise, check what your organization allows.** SSH is on by default there, while remote control stays off until your admin turns it on. These options aren't available to every organization yet. HIPAA organizations can't use remote control, and they follow their own steps for SSH.

**5. Repeat for every machine.** A cluster and a lab workstation are separate connections, and each is set up with one of the two methods.